**Q: My understanding was that Messages API calls from a `limited` sandbox only fail if the key is someone else's. Is that the whole rule?**

That is half of it. In a `limited` cloud sandbox of Claude Managed Agents (beta), another organization's key gets 403 on Messages API, Message Batches API, Models API and similar requests in general. The other half concerns the Messages API requests that redeem a fallback credit. Those fail with a key from any organization: 400 for the session's organization, and 400 or 403 for another. Both errors reach sandboxes in stages from December 14, 2026, so look for either kind of request in your sandbox code and move it even if it currently succeeds.